**Q: I'm new to the Anthropic Go SDK and was asked to script our organization's plugins. Where does that part of the client live, and what can it do?**

Organization plugins are handled by `client.Beta.Organization.Plugins`, a beta service in anthropic-sdk-go. Five methods sit directly on it: `New`, `Get`, `Update`, `List` and `Delete`. Three sub-resources hang below it: `Versions`, `InstallationSettings` and `Shares`. You reach each one by extending the chain, as in `client.Beta.Organization.Plugins.Versions`.

Every one of these calls uses a path that begins with /v1/organizations/plugins. For example, `List` on the service sends GET /v1/organizations/plugins, while `Shares.List` sends GET /v1/organizations/plugins/{plugin_id}/shares. Keep `Beta` in the chain, since these plugin methods belong to the SDK's beta surface.